**Q:** My stream consumer dropped for ten minutes during a workflow run. Did I lose those progress updates, and should I move to push notifications?

**A:** You can recover them. In Claude Managed Agents (beta), you follow a dynamic workflow run through its `workflow_run.*` events, such as `workflow_run.created`, `workflow_run.phase_started` and `workflow_run.status_ended`. They appear on the primary thread's stream, and listing the session's events returns them too, so list the events to fill the gap. Push isn't an option, because these events have no webhooks. The events are also the extent of your view of the run's control: you don't see the workflow itself or the agent's calls that start and manage runs. Keep tracking a run until `workflow_run.status_ended` arrives, which is always its last status event.